Dana, a developer at an engineering firm, wants Claude to answer questions about a technical manual that runs far longer than anything she can fit into one request. Her first idea was to paste in as much as possible and hope the answer sat near the start.

The technique that fits her case is Retrieval Augmented Generation (RAG). It is meant for documents too big for a single prompt. Dana's application cuts the manual into chunks, which are smaller pieces of text. For each question, it selects the most relevant pieces and sends only those to Claude through the Claude API. The full manual never has to travel in one enormous prompt, because each prompt carries the question plus the parts that bear on it.